**Q: On call, didn't write this service. Logs show `tool_choice: type "tool" and "any" are not supported for this model.` from the Claude API. Will retrying clear it?**

No. It's a 400 caused by the request itself: it forces a tool call through `tool_choice` type `any` or `tool`, and the model rejects that. Claude Fable 5.1 and 5.2, Claude Mythos 5.1 and 5.2, Claude Opus 5.5 and 5.6, and Claude Sonnet 5.5 and 5.6 all do.

Change the request. If the tool should really be called, send this and name the tool in the prompt, for example "Use the get_weather tool to answer":

```json
"tool_choice": {"type": "auto"}
```

`auto` doesn't guarantee a call, so check for one and retry if it's missing. If the forced call only extracted JSON, switch to structured outputs (`output_config.format`).